**Q: I teach at a community college and someone mentioned an Anthropic course for teachers. Is there a test at the end, or do you just read through it and you're done?**

The course is AI Fluency for educators, offered on Claude Academy, and it does end with a test. The last step is a final course quiz that goes back over the material, specifically the 4D Framework and how it applies to course design, learning objectives, assessments and learning materials developed with AI. Reading to the end is therefore not the whole story if you want the completion badge. The badge for AI Fluency for educators is added to your account once you pass that final quiz, which takes a score of 80% or higher.